At a commercial roofing firm, a sales coordinator named Grace spends Monday mornings looking for prospects. People visit the company website and some fill in the quote form, but she has no regular way to turn that activity into a call list or follow-up campaign. Ploy, an AI marketing platform available as a plugin in the Claude marketplace, describes two relevant functions. Its listing says users can review identified visitors and form submissions to find new leads. It also says users can run marketing workflows using their connected tools and business data. The plugin's tool list includes `ploy_visitors` and `ploy_form_submissions`. With a Ploy account connected, Grace could do the review in Claude, then look over the results and publish a growth workflow when she is ready.